**Q: Events act randomly in my Linux Zoom Meeting SDK integration. Likely cause?**

Suspect your listeners. The fast decision tree in the Zoom plugin's Meeting SDK Linux preflight runbook attributes random event behavior to listeners that were attached multiple times or detached too early. The Zoom plugin is a Claude plugin kept in Anthropic's knowledge-work-plugins repository. Other checks in the same runbook bear on this symptom: register event handlers when you initialize the SDK, keep callback, promise and event handlers idempotent to avoid duplicate actions, and remove listeners and subscriptions during component or app teardown.